**`X-MCP-Subscription-Id` on a first-subscribe challenge**

`X-MCP-Subscription-Id` normally tells a webhook receiver which signing secret to use. In the MCP Events extension (SEP-3415, created 2026-10-05), the first subscribe is an exception. The server sends its verification challenge while `events/subscribe` is still being processed, so the header holds an `id` that the receiver has not been given. The receiver therefore tries the secrets registered with it that have no associated `id` yet, and it echoes the challenge nonce only if one of them verifies the signature. It MAY record the header's `id` against the matching secret immediately.